**`computer_20251124` and the toolset are mutually exclusive**

`computer_20251124` is an earlier version of Claude's computer use tool, one that requires a beta header. It cannot share a Claude API request with `computer_toolset_20260801`, the toolset version, so a given `tools` array holds one of them or the other. The toolset has a second conflict as well: no other tool in that request may be named `computer`. When moving an integration to the toolset, replace the `computer_20251124` entry instead of adding the new entry next to it.